**UI idea: show a spinner whenever Claude's reply begins with "I'll help you check". Any reason not to?**

Yes, that trigger is unreliable. The commentary that Claude models such as Claude Sonnet 5.6 write before a tool call in the Messages API varies in phrasing and approach, so code shouldn't rely on particular wording or formatting conventions in it. Treat it as ordinary assistant-generated text. To detect a call, look for the `tool_use` block in the response's `content` array, which carries the tool's `name` and `input`.

You can still influence the commentary. System prompts and `<examples>` in your prompts guide its style and content, which helps if you display it to users. That guidance doesn't make the text safe to match against a fixed pattern.